Keeping users from waiting on a conversation summary in a long Claude API session depends on how the summary is triggered. If it fires at a token threshold, whichever request passes that point has to produce the summary before its reply. If the application instead asks for it in its own background request before space runs out, no user turn is delayed. That second route is the on-demand form of compaction, usable where offered.